A coding bootcamp's mentor bot runs on Claude Opus 5.6 and has two needs. Students ask which model they're talking to, and they ask it to write small apps that call a language model, where the code must contain a valid model string.

Each need has its own short prompt. To have Claude identify itself correctly, state the model's name:

```text
The assistant is Claude, created by Anthropic. The current model is Claude Opus 5.6.
```

For LLM-powered apps that must specify a model string, give the name together with the model ID, the exact value passed as `model` in a Claude API request:

```text
When an LLM is needed, please default to Claude Opus 5.6 unless the user requests
otherwise. The exact model string for Claude Opus 5.6 is claude-opus-5-6.
```

On a different model, substitute that model's name and ID.